**Q: Our MCP extension lives in an `experimental-ext-` repo. To reach Beta, do we just add a beta folder there?**

No. Everything inside an `experimental-ext-<name>` repository is Experimental. Under SEP-3392 (created 2026-09-25), a Model Context Protocol extension in such a repository enters Beta by moving into an `ext-<area>` repository, under `specification/beta/`. The destination is either an existing repository for that area or a new one that the Core Maintainers create. They MAY create the new one by renaming your experimental repository, which is what they did for `ext-tasks` and `ext-skills`. The move follows acceptance of an Extensions Track SEP, which is the entry requirement for Beta.